The `system-design` skill in Anthropic's Engineering plugin (repository anthropics/knowledge-work-plugins) lists its triggers in the description field of its SKILL.md file. Four phrases are named there: "design a system for", "how should we architect", "system design for" and "what's the right architecture for". The description adds that the skill also applies when the user needs help with API design, data modeling or service boundaries.